**A 400 at batch creation, or an errored result, on the Claude API**

Two different failures in Claude API batches can share a cause. In the first, the call that creates the batch returns a 400 error identifying a particular request; this happens when a `server-side-fallback` beta is on. In the second, no such beta is present and the affected request shows up as an errored result instead. If either appears after request bodies were copied from non-batch code, look for `fallbacks`, a parameter that batches don't take.